Conductor is an agent that builds other agents. Cresta built it on the Claude Agent SDK, and the Cresta team evaluates Conductor with every new Claude model. Anthropic describes the project in "How Cresta turned CX expertise into an agent builder on the Claude Agent SDK," where CX refers to customer experience.